How a skill gets started decides whether it is counted in an organization with customer-managed encryption keys. If Claude invokes the skill without a slash command, the use is recorded. If a person types a command like `/skill-name` in Claude Code or Cowork, it is left out. A skill that people mostly launch by hand can thus look rarely used. Two places in the Claude Enterprise Analytics API show this undercount: skill usage, and the Cowork skill counts within user activity.